**`model` values that Amazon Bedrock refuses**

The `model` field of the beta Create Agent endpoint (`POST /anthropic/v1/agents`) for Claude Managed Agents on Amazon Bedrock expects an inference profile ID. Three other forms are refused with a 400 error:

- a Claude model name, such as `claude-sonnet-5-5`
- an ID with no geography prefix, such as `anthropic.claude-sonnet-5-5`
- an inference profile ARN

An accepted value carries the prefix:

```json
{"model": "us.anthropic.claude-sonnet-5-5"}
```